A freelance developer named Tomás has taken over a half-finished Zoom app from a client. The settings file is empty, and he needs to know which two values identify the app to Zoom and where to look them up.

The OAuth environment variables reference in the Zoom plugin, a partner-built plugin in Anthropic's knowledge-work-plugins repository, marks two keys as required. `ZOOM_CLIENT_ID` holds the OAuth client identity, and `ZOOM_CLIENT_SECRET` holds the OAuth client secret. Both values sit in the same place: Zoom Marketplace -> OAuth app -> App Credentials.

Tomás opens the client's OAuth app in Zoom Marketplace, goes to App Credentials, and copies the two values into `.env`:

```
ZOOM_CLIENT_ID=
ZOOM_CLIENT_SECRET=
```

These are the only two of the reference's four standard keys listed with a plain "Yes" under Required.